**I just joined a legal team that uses the Epiq AI plugin in Claude. I'm assuming I'll need to learn some special search syntax before I can find any documents with it. Is that right?**

That assumption doesn't match how the plugin is described. The Claude marketplace listing for Epiq AI says that users discover and analyze key information and documents with natural language queries, meaning questions written in ordinary words. The plugin surfaces Epiq AI™ project and matter information directly in Claude for fact research in legal and compliance matters, and its tools include search_documents and search_entities. Going by the listing, natural language is the way you both find material and analyze it.